Searching a codebase's tool definitions is a practical step before pointing it at Claude Fable 5.2, and two findings call for a change. An advisor whose `model` is anything other than `claude-fable-5-2` or `claude-mythos-5-2` won't suit a Claude Fable 5.2 executor and must be repointed. A declaration of `computer_20251124` triggers a 400 error outside Amazon Bedrock and should become `computer_toolset_20260801`. These findings map to the two tools affected by a move from Claude Fable 5.1: the advisor tool and computer use.